**Who can lift the block on a host that a Claude Tag Bundle should allow?**

If a request to allow a host runs into a block entry that the API can't change, the block has to be changed in claude.ai. Your Anthropic account team is the contact when the entry isn't listed there. Removing the host from the request is the alternative that leaves the block alone. In the Claude Tag API (beta, limited to Claude Enterprise organizations), this advice belongs to the domain entry form of `credential_host_restricted`.